Before placing a bucket for Sealed Safety Data in an AWS account that other teams use, or that holds several buckets, check who has broad permissions there. Two groups are able to open Transcripts and Safety Case files, remove files, and end Anthropic's access: people with wide Amazon S3 and AWS KMS permissions, and people allowed to create IAM roles. Anthropic recommends a dedicated account holding only this bucket for customer-owned storage, the Enterprise Frontier Safeguards (EFS) beta feature that keeps the data in your own cloud account.